**One passage, two supporting sentences**

A stretch of an answer sometimes rests on more than one statement in a document. The Claude Cookbook shows this with PetWorld, a made-up company whose support bot is asked where an order's tracking number is. Its answer says that the number arrives by email after shipping and that support should be contacted after 48 hours without one. That passage is marked `[1] [2]`, since two sentences from "Order Tracking Information" back it up. The Claude API citations feature represents this by attaching multiple citation objects to a single text block.